A port-logistics company doesn't control the outbound proxy between its customs-paperwork agents and the model. A contractor runs it, and it drops anything missing from an approved list. The company is about to upgrade from 0.16.0.

After an upgrade of self-hosted Claude Managed Agents from 0.16.0 or earlier, model calls can fail when a proxy filters requests to the Claude API. The proxy has to allow two items: the `anthropic-beta` header and the `thinking.block_binding` field. One is a header and one is a field, so the request to the contractor should name both exactly.

If the contractor can't make the change, there is an alternative on the company's side: turn off earlier thinking. Whichever route is chosen, the work is done while the old release is still running, and any setting is changed only in the new release's files.